**Concurrent `events/stream` requests in MCP**

`events/stream` carries one subscription per request in the Model Context Protocol Events extension (SEP-3415, created 2026-10-05), and a client MAY hold several such requests open concurrently. Adding a subscription means opening another stream, and removing one means cancelling only that stream. Each stream consumes a TCP connection on HTTP/1.1, so a client with many subscriptions effectively depends on HTTP/2 multiplexing.